**Q: I'm new to Slack's search syntax. What do I type to see only what a certain colleague wrote, or only what was sent to me?**

You want the user filters. The slack-search skill, part of the partner-built Slack plugin in anthropics/knowledge-work-plugins, lists three:

```
from:<@U123456>
from:username
to:me
```

A sender can be named in two ways. The form `from:<@U123456>` returns messages from a specific user identified by ID, where `U123456` is only a placeholder for the real one. The form `from:username` returns messages from a user identified by Slack username. For the other direction, `to:me` finds messages sent directly to you.